**Task budgets and adaptive thinking**

A task budget is an advisory token allowance for a full agentic loop, set through `output_config.task_budget` in the Claude Messages API (beta header `task-budgets-2026-03-13`). Its count includes thinking tokens along with tool calls, tool results and output. Adaptive thinking lets Claude determine when and how much to use extended thinking. On a model that supports task budgets, such as Claude Opus 5.6, adaptive thinking scales down as the budget depletes.